**Stopping developers from reopening blocked paths**

Oskar, a systems administrator at a publishing company, denied several directories for his developers' coding sessions. One developer reopened them for shell commands by adding an exception in her personal configuration. Oskar searches the central settings for a way to forbid that and finds nothing.

The exception is `sandbox.filesystem.allowRead` in the developer's own Claude Code settings, which lets sandboxed commands read denied paths. The remedy is `sandbox.filesystem.allowManagedReadPathsOnly`, set to `true`. The Enterprise Admin Console can't set this key, so Oskar puts it in the computer's managed settings. It stops the override for `sandbox.filesystem.denyRead` and for `Read` deny rules.

Before setting it, Oskar checks the **Capabilities** page under **Organization settings > Desktop 3P**. If his organization uses **Block reads outside working directories**, he shouldn't set the key, because that setting then doesn't reach sandboxed commands.